Kenji, a maintainer of anthropics/claude-code-playground, has Claude Code help him tidy a `settings.json` example and prepare the commit. He is used to seeing commits elsewhere end with a line that credits a helper or names the AI model involved, and he asks whether his should carry one.

In this GitHub repository it should not. Its `CLAUDE.md`, the instruction file for Claude, contains a one-line rule: "Do not add attribution trailers or model identifiers to commit messages." An attribution trailer is a line at the end of a commit message that credits a contributor, and a model identifier is a name or ID for a model. The rule concerns commit messages in anthropics/claude-code-playground. Kenji's commit message leaves out both the credit line and any model name.